A project tag value containing a space, `+` or `&` is passed unencoded to the SDK or the `ant` CLI, since both encode keys and values for the caller. The same value in a hand-written URL for a Claude Platform usage or cost report has to be URL-encoded by the developer, as does a `+` or `=` in a key. This applies to project tag requests in the Usage and Cost Analytics API, a beta feature with the header `analytics-usage-cost-2026-08-24`.